**A Python request with no version setting still carries an API version**

The call below names a model, a token limit and a message, but no Claude API version.

```python
from anthropic import Anthropic

client = Anthropic()
message = client.messages.create(
    max_tokens=1024,
    messages=[{"role": "user", "content": "Hello, Claude"}],
    model="claude-opus-5-6",
)
```

A version goes out anyway, because the Anthropic Python SDK adds one that matches its own major version. It travels in the `anthropic-version` header. Developers can replace the value for a whole client or for one call, but the SDK's types might then be wrong, and its behavior might be unexpected or undefined.